# Compatibility notes: moving a Claude API tool loop between models

An agent loop that sends reminders or adjusts effort depends on features that vary by Claude model and platform.

**Cost of deleting a reminder.** Inserting a reminder into history and removing it on the following request edits the history, so the prompt cache misses from that spot. These models additionally lose every later thinking block: Claude Opus 5.6, Claude Opus 5.5, Claude Sonnet 5.6, Claude Sonnet 5.5, Claude Haiku 5.5, Claude Fable 5.2, Claude Fable 5.1, Claude Mythos 5.2, and Claude Mythos 5.1.

**With the beta `mid-conversation-system-clear-at-2026-08-21`.** Add a fresh `role: "system"` message with `clear_at: "next_user_message"` after each `tool_result` message and leave the previous ones untouched. Availability matches mid-conversation system messages, so Claude Sonnet 5 does not have it.

**Without that beta.** The reminder becomes a `text` block in the same user message as the tool results, positioned after them. Earlier copies stay in the history here as well.

```json
{"role": "user", "content": [
  {"type": "tool_result", ...},
  {"type": "text", "text": "Reminder: cite the file path for each finding."}
]}
```

**Claude Sonnet 5.5.** This model can ignore reminders that follow every tool result. The warning covers both the `clear_at` message and the `text` block, so neither should be sent that often.

**Per-message effort.** The beta `mid-conversation-output-config-2026-07-01` changes effort through a `role: "system"` message with `content: []` and `output_config: {effort: ...}`. It covers Claude Opus 5, Claude Opus 5.5, Claude Opus 5.6, Claude Fable 5.1, Claude Fable 5.2, Claude Mythos 5.1, Claude Mythos 5.2, Claude Sonnet 5.5, Claude Sonnet 5.6, and Claude Haiku 5.5 with thinking on, and the platform must also offer it. Claude Opus 4.8, Claude Fable 5 and Claude Mythos 5 accept mid-conversation system messages but are not on this list.